Four more months of reliable knowledge, October 2026 in place of June 2026, are available to Claude Opus 5.5 users at an unchanged base price of $4 / $20 per million input and output tokens. The 1M context, 128K synchronous max output, `medium` default effort and always-on adaptive thinking also carry over. The model that offers this is Claude Opus 5.6, the current Opus model.